`customer-bucket-setup-gcs.tf` is the Terraform file that creates a Google Cloud bucket for customer-owned storage in Enterprise Frontier Safeguards (beta). Even when you register the bucket with the Admin API, you download it from the Claude Console:

1. Open the Data retention page in the Anthropic organization that registered the bucket, and select **Organization** at the top.
2. Click **Finish setup** beside that bucket.
3. Select **Terraform** and enter your project's ID.
4. Save the file to an empty folder.